**Checking my understanding: in the Zoom plugin's meeting examples, the token goes in a bearer header, and only calls that carry JSON add a content type?**

That matches the meeting lifecycle examples in the Zoom plugin, a partner-built Claude plugin in anthropics/knowledge-work-plugins. Requests to the Zoom REST API authenticate with `Authorization: Bearer ACCESS_TOKEN`. The create and update requests have a JSON body, so they also send `Content-Type: application/json`. The request that gets meeting details sends the authorization header alone. The Node.js create and update helpers set the two headers this way:

```javascript
headers: {
  'Authorization': `Bearer ${accessToken}`,
  'Content-Type': 'application/json'
}
```